**Adding a download limit to an existing managed deployment**

An organization whose devices already get Claude Desktop's inference provider or bootstrap keys from a profile or policy shouldn't create a second one to limit file downloads from SSH hosts and WSL Code sessions. The limit is added to the existing profile or policy, once devices run version 5.1231.0 or later. A bootstrap server or the Enterprise Admin Console needs the matching value as well, since leaving it out there makes the key count as unset. The key to add is `remoteFileDownloads`.